Marta keeps the recipes for her catering business as text files in one folder. One afternoon she asked Claude Code to create a file for a new menu, and the name matched a file she had written months earlier. Her old menu was replaced without a word. Since then she has listed the folder by hand before asking for any new file.

Claude Code 2.1.359, released on January 5, 2027, addressed this in Write, the tool Claude uses to create files. The release improved Write so that Claude checks for an existing file before it creates one, instead of silently replacing it. Marta can see which version she has installed by running this in her terminal:

```
claude --version
```